**How do I find out if an output failed to save?**

*An agent on our self-hosted Claude Managed Agents server wrote several files, and I want to know whether the server failed to store any. Where would that show up?*

Look at the session's `session.error` events, which report outputs the server couldn't store. List events of that type with both betas, `managed-agents-2026-04-01` and `self-hosted-files-2026-12-09`. In the Python SDK, with the client pointed at your server:

```python
client = Anthropic()
session_id = os.environ["SESSION_ID"]
betas = ["managed-agents-2026-04-01", "self-hosted-files-2026-12-09"]

events = client.beta.sessions.events.list(
    session_id, types=["session.error"], betas=betas
)
```

Run this check after waiting for outputs to sync and before downloading. The Files API is in preview on self-hosted servers.